**What a missing `refresh_token` grant says about an MCP client**

An OAuth client that lacks support for the `refresh_token` grant is either unable to keep refresh tokens in secure storage or has no way to put them to use. Its registration carries that signal, because registering supported grant types is mandatory under OAuth 2.1. For the Model Context Protocol (MCP), whose authorization is based on OAuth 2.1, this reasoning was laid out in SEP-2207 (OIDC-Flavored Refresh Token Guidance, created 2026-02-04, status Final) to justify checking client metadata for grant types.